**I installed Claude Desktop but can't find anything called "Claude Code" in it. Is that a separate app?**

You already have it. Inside the Claude Desktop app, Claude Code is the tab labeled **Code**, so there is no second desktop application to hunt for. The app holds other things next to it, which may be why you missed it: regular chat lives there, and so does Cowork, which handles longer agentic work. When you want Claude Code, open the Code tab. Chat and Cowork are the other parts of the same Claude Desktop install.